A mobile game developer, Kenji, has a chain of backup models in his personal Claude Code settings. His studio's repository defines a chain as well. He has seen permission rules from both files add up, so he expects one longer chain, but inside that repository his entries are not used.

The key involved is `fallbackModel`. Claude Code merges most list keys across settings files, but this one is an ordered chain in which position carries meaning, so Claude Code takes the whole value from the highest-precedence file that defines it. The shared `.claude/settings.json` ranks above his `~/.claude/settings.json`, which is why the studio's chain wins.

To use his own order in that project, Kenji writes the complete chain in `.claude/settings.local.json`, which ranks above the shared file. Managed settings or `--settings` would still outrank it if either defined the key.